**How `Ctrl+L` behaved in earlier Claude Code versions**

`Ctrl+L` now redraws the screen in Claude Code's fullscreen rendering (a research preview) and keeps the conversation and your input, but older releases differed. Starting with v2.1.260 and before v2.1.280, pressing `Ctrl+L` cleared the screen in fullscreen rendering, and so did `Cmd+K` where it reached Claude Code. Before v2.1.238, pressing `Ctrl+L` twice within two seconds ran `/clear`, the command that starts a new conversation.